**Q: As far as I know, effort is fixed per request, and changing it mid-conversation costs you the prompt cache. Still true on Claude Opus 5?**

There is now a way to change it and keep the cache. Per-message effort entered beta on the Claude API on September 1, 2026 for Claude Opus 5, Claude Fable 5.1, and Claude Mythos 5.1. It changes effort for later turns while preserving the prompt cache.

Two steps are involved:

1. Include the `mid-conversation-output-config-2026-07-01` beta header in your requests.
2. Inside `messages`, add a message with `role: "system"` that carries `output_config.effort`.

The new effort applies to the turns that come after that system message.